Three averages sit in a spreadsheet for a pub quiz question generator built on Claude: one for the prompts used while tuning, one for a validation batch and one for a held-out batch. Questions are graded on both accuracy and difficulty, and teammates keep asking which grade the averages describe.

The hillclimb eval report records this in the `summary` object of `state.json` (schema v2):

```ts
headline_metric?: string,
test?:  SplitScore,
val?:   SplitScore,
train?: SplitScore,
```

`test`, `val` and `train` are optional `SplitScore` values, one for each split of the data. `test` is the headline and is shown with CI (confidence interval) bars. `headline_metric` is the id of the metric those split scores were computed over, and it also titles the score-by-split chart. Setting it to the id of the accuracy metric tells teammates that the three numbers measure accuracy.